**A blocked email was moved or marked as read**

An incoming email with a blocked Microsoft Purview label can end up moved, copied, marked as read, or given a category or importance, even though Claude remains blocked from reading it. Forwarding, redirecting, and deleting are outside what this mechanism can do. The mechanism is an inbox rule created earlier by Claude, which acts on later mail, labeled mail included. Inbox rules are one of the things not checked by sensitivity label blocking, a beta for Claude Enterprise plans.